# Troubleshooting: the accessibility variable is set, but Claude Code's screen reader mode is off

**Symptom.** `CLAUDE_CODE_ACCESSIBILITY=1` is set in the terminal, yet the Claude Code CLI starts without announcing screen reader mode.

**Cause.** The two settings are easy to confuse. `CLAUDE_CODE_ACCESSIBILITY=1` is unrelated to screen readers. It keeps the terminal cursor visible for screen magnifiers, and it does not switch on screen reader mode, the plain sequential output intended for screen reader users.

**Fix.** On Claude Code 2.1.181 or later, set the variable that does control the mode. It applies to every session in that terminal:

```bash
export CLAUDE_AX_SCREEN_READER=1
claude
```

The other two correct methods are running `claude --ax-screen-reader` and adding `"axScreenReader": true` to `~/.claude/settings.json`.

**Check.** Read or listen to the very first line of the new session, which states that the mode is on. With Claude Code v2.1.206 or later and the environment variable, it reads `[Screen Reader Mode: on via env]`. The same line ends in `via flag` or `via settings` for the other methods.

**If something still fails.** Open an issue in the Claude Code GitHub repository at https://github.com/anthropics/claude-code/issues. Mention the screen reader in the issue title. In the report, give the operating system, the terminal application, and the name and version of the screen reader.